**Making a team convention apply in every Slack session**

A rule that Claude should follow each time it works in a Slack channel, like a required report format, needs to be read in every session and take priority over whatever Claude has saved to channel memory. Claude Tag's custom instructions do both. Who can write them depends on how wide the scope is: channel members edit their channel's version on its Configure page, Claude Tag admins cover channels and workspaces, and an Owner can set them at any level, including the whole organization.